A backend developer opens an agent's config file and sees file paths where he expected a prompt string and skill IDs. He wonders whether the API accepts those.

In Anthropic's anthropics/claude-for-legal repository, the managed-agent `agent.yaml` manifests use the real `POST /v1/agents` field names plus a few conveniences that `deploy-managed-agent.sh` resolves before sending:

```
system: {file: ../../<plugin>/agents/<agent>.md, append: "..."}
  → system: "<inlined contents + append>"
system: {text: "..."}
  → system: "<text>"
skills: [{from_plugin: ../../<plugin>}]
  → [{type: custom, skill_id: ...}, ...]
skills: [{path: ../../...}]
  → skills: [{type: custom, skill_id: <uploaded-id>}]
```

The `file` form inlines the prompt file and adds the append text. `from_plugin` uploads every `skills/*` under that directory, while `path` resolves to the uploaded skill's ID. The paths he sees are resolved by the script and are how the manifest references the plugin's prompt and skills.